A developer builds a tool that writes museum exhibit summaries from online material, and runs it as an outcome-driven session, in which a grader assesses the agent's work. The plan is for the grader to open each cited page and confirm the dates, so the developer adds the museum sites to the permitted list and expects that to be enough.

On Claude Managed Agents (beta, header `managed-agents-2026-04-01`), the grader in outcome-driven sessions runs without `web_search` and without `web_fetch`. That holds regardless of the web tool settings. Adding hosts to `allowed_domains`, trimming `blocked_domains`, or omitting both lists changes what the working agent's web tools can reach, but none of it gives the grader those tools.

The summary tool's design should therefore not depend on the grader searching the web or fetching a cited URL. The domain lists remain worth setting for the agent that does the research.